**Acting on typed commands before Claude sees them in Claude Code**

Three tasks in Claude Code share one moment in the session: stopping a certain command from being invoked directly, supplying extra context for one skill, and recording which commands people run. That moment comes as a user-typed command is turned into a prompt, ahead of its delivery to Claude. The hook event that fires there, and the one to attach a handler to for these tasks, is `UserPromptExpansion`.